**Idle timeouts longer than 24 hours in Claude for Government**

A tenant that had once saved an idle timeout above 24 hours saw that value ignored until release 2026.08.26.1 of Claude for Government, when it took effect with a cap of 96 hours. That cap, equal to 5,760 minutes, became the highest value a tenant admin could choose, while 24 hours remained the default. These numbers belong to the setting called "Session idle timeout".